A high-school competition coach launches a proof attempt on a hard geometry problem and plans to go teach for three hours. Will it finish without him? Under Claude Code's default permission mode, a run of Anthropic's math-proof plugin pauses for approvals. Claude Code asks him to approve file writes and, in the multi-agent `/math-proof:siege` skill, the shell commands of the judge sub-agent, which are short Python checks and file copies. The plugin's README gives two options: stay within reach to answer those prompts, or use the unattended `claude -p` form with `--dangerously-skip-permissions`, which it restricts to a disposable container or VM and a non-root user. Apart from giving approvals, he should type nothing while the run is going.